The filesystem of the claude-quickstarts Cloudflare Worker self-hosted sandbox demo lives in the memory of the Durable Object that serves as the session's runner. When that object is evicted, the filesystem is gone. For this reason the demo's README says to treat the variant "as a reference for the runner API, not as somewhere to keep work."